**Q: I usually run Claude Code at `medium`, but I'd love my code-review subagent to always reason harder. Can one subagent or skill have its own effort?**

It can. Set `effort` in the frontmatter, the metadata block at the top of the skill's or subagent's markdown file:

```yaml
---
effort: xhigh
---
```

While that level applies, the skill or subagent runs at it, whatever level you launch with, save, or pick in the session.

Two things still take priority. If the `CLAUDE_CODE_EFFORT_LEVEL` environment variable is set, its level applies instead of the frontmatter value. A cap also continues to limit the level, whether it comes from the `maxEffortLevel` setting or from an organization effort cap.